The benchmark guidance for the skill-creator plugin's analyzer agent describes two opposite patterns for an expectation, which is an assertion checked on every run. When the expectation always passes with the skill but fails without it, the skill clearly adds value there. When it always fails with the skill but passes without it, the skill may be hurting. The comparison is between the with_skill and without_skill configurations recorded in benchmark.json.